`group_by[]` is the query parameter that groups results on `/v1/organizations/usage_report/messages`, the usage endpoint of Claude Platform's legacy Usage and Cost API for Claude Console organizations. Combined with one-day buckets, it gives daily usage by model:

```text
group_by[]=model&bucket_width=1d
```

The parameter can appear more than once, which groups by several dimensions. This query groups by data residency and by model:

```text
group_by[]=inference_geo&group_by[]=model
```